**Checking a process before `kill -9`**

Force-killing a leftover Claude Code supervisor on macOS or Linux is appropriate only after a second `claude daemon stop --any --keep-workers` has left the process in place and its arguments show Claude Code started with `daemon`:

```bash
ps -ww -o args= -p <pid>
kill -9 <pid>
```

Skip the second line for any other program. Should `claude agents`, which opens agent view (research preview), then fail to start a supervisor for your background sessions, remove `~/.claude/daemon.lock`. This procedure is for a stop command whose output contained `was not sent SIGKILL`.